**Where LetsFG handles payment**

LetsFG's listing in the Claude marketplace says that payment for flights and hotels runs on letsfg.co, outside the chat. It adds: "Neither Claude nor LetsFG sees your card details." The user asks Claude for travel options in the conversation, while the payment itself takes place on the LetsFG website. Both statements are LetsFG's own description of its plugin.